**Q: Which Claude Code hook events let me filter by the tool being used?**

Five events compare their matcher against the tool name: `PreToolUse`, `PostToolUse`, `PostToolUseFailure`, `PermissionRequest` and `PermissionDenied`. The matcher is the field that narrows which occurrences of an event trigger your hook. Typical values are `Bash` for a single tool, `Edit|Write` for either of two tools, and the regular expression `mcp__.*` for MCP tools, whose names begin with `mcp__`.

`PreSkillShellCommand` is a related case. Its matcher filters on the tool that runs the command, with values `Bash` and `PowerShell`. Other events use different fields: `SessionStart`, for example, matches on how the session started, so a tool name is the wrong kind of value there.